**The `plugins.marketplaces` JSON form for a `url` marketplace (Claude Desktop)**

`plugins.marketplaces` was the JSON array, for non-MDM users or Bootstrap, that described a `url` plugin marketplace in Claude Desktop v1.32352.0 (2026-08-17), when this marketplace type was in beta. An entry set `source` to `url`, gave strings for `url` and `manifestSha256`, and chose one of four values for `credentialKind`: `anonymous`, `userGit`, `credentialHelper` or `inferenceCredential`.

```json
{
  "plugins": {
    "marketplaces": [
      {
        "source": "url",
        "url": "<string>",
        "manifestSha256": "<string>",
        "credentialKind": "<anonymous|userGit|credentialHelper|inferenceCredential>"
      }
    ]
  }
}
```